Timing matters for external hardware used with the Zoom Probe SDK: when no devices turn up, one thing to verify is that USB or Bluetooth devices were connected before page load. For virtual devices, the question is whether the drivers are installed and recognized by the browser. Both checks belong to the "No media devices detected" entry of "Probe SDK Common Issues", the troubleshooting guide in the partner-built Zoom plugin for Claude, which applies when `requestMediaDevices` yields empty sets.